# Design note: debugging logs and guardrails for a Claude Agent SDK service

**Goal.** A team runs an agent on the Claude Agent SDK and wants two things: a log of tool calls to help with debugging, and a barrier against destructive shell commands. Both are standard uses of hooks, the callback functions that the SDK runs on agent events. Hooks can log and audit tool calls (for debugging, analytics or compliance), and they can block dangerous operations, including destructive shell commands and unauthorized file access, before those operations execute.

**Structure.** Each hook is defined by the same three steps: select an event, add a matcher if filtering is wanted, and write the callback. At run time the SDK checks agent events against what is registered, calls the callback on a match, and applies the value that comes back.

- *Guardrail hook.* The event is `PreToolUse`, because blocking has to occur before the tool call. A matcher, which is a pattern tested against a target such as the tool name, restricts it to the relevant tool.
- *Logging hook.* The event is `PostToolUse`, so entries correspond to tool calls that succeeded. The matcher is optional and can be left out.

**Interaction with settings files.** The callbacks in code are not the only hooks in play. Default `query()` options also bring in shell command hooks that are defined in settings files, and the team already has some of these.

**Constraint.** Any later change that sets `settingSources` (the TypeScript option) or `setting_sources` (the Python option) must list the source in which those shell command hooks live. Leaving that source out means the hooks are no longer kept. Reviewers should check the option whenever it is added or edited.